**Briefing: the Does It Make Sense? plugin**

Does It Make Sense? is a plugin in the Claude marketplace, listed at claude.com/marketplace/plugins/does-it-make-sense. Its maker is Lex from SigmaStudioz, and the listing carries the "Anthropic verified" label. The two names mark different roles: Anthropic verified the plugin, while Lex from SigmaStudioz made it.

The marketplace listing sums up the plugin's purpose in one sentence: "Explain an existing build, trace actual behavior back to the end goal, and recommend evidence-backed refinements within scope." That sentence names three jobs.

The first job is explanation, and its subject is a build that already exists. The second is tracing, which starts from what the build actually does and follows that behavior back to the end goal. The third is recommendation, and the listing attaches two qualifiers to it: the refinements are backed by evidence, and they stay within scope.

This description of Does It Make Sense? is the listing's own account of what the plugin does.